Fetching a skill's newest version from the Claude API does not require knowing its ID: the literal word `latest` at the end of the path returns the most recent version. For a specific version, a version ID goes in that same position. If the request includes the `skills-2025-10-02` beta header, versions are addressed by Unix epoch timestamp instead. This string slot is the `version` path parameter of Get Skill Version, `GET /v1/skills/{skill_id}/versions/{version}`.